Lena, a bioinformatics researcher, asked Claude Code to keep an eye on an alignment job that takes about an hour. A few minutes in, the watching ended although the job was still running.

Nothing broke. Claude was using the Monitor tool, which watches things in the background, and every watch Claude starts carries a deadline. The default is 5 minutes and the ceiling is 30 minutes. In a non-interactive run given a single prompt with `-p`, the ceiling is lower, at 10 minutes.

When the deadline arrives, the watch ends and Claude receives one notice, which lets it start the watch again if it's still needed. No single watch can span Lena's hour-long job, so covering it means Claude restarting the watch after it expires.